`id`, `created_at` and `updated_at` are read-only String attributes of the `anthropic_beta_spend_limit` resource in the Anthropic Terraform provider. `id` is the unique tagged ID of the spend limit and has the form `spl_...`. `created_at` is the RFC 3339 datetime at which the limit was created, and `updated_at` is the RFC 3339 datetime at which it was last modified.